**Claude Opus 5 bug-finding: many real bugs, few false positives**

Claude Opus 5 reviews code with high recall and high precision together. It finds real bugs at a high rate per pass, and the additional findings it raises are mostly real issues rather than false positives. This accuracy holds at lower settings of effort, the parameter that controls how much the model thinks. That supports a staged workflow, with a fast pass at review time and a more thorough pass later.